**What's the minimum I need in a Go request to switch on compaction for `claude-opus-5-6`?**

Two settings on `anthropic.BetaMessageNewParams`: the beta value and the edit. Compaction is a beta context-management feature of the Claude API, so list `compact-2026-01-12` in `Betas`. Then add an `OfCompact20260112` entry to `ContextManagement.Edits`, pointing to an empty `BetaCompact20260112EditParam`. Send it through the Anthropic Go SDK's beta call:

```go
params := anthropic.BetaMessageNewParams{
    Model:     "claude-opus-5-6",
    MaxTokens: 16000,
    Betas:     []anthropic.AnthropicBeta{"compact-2026-01-12"},
    ContextManagement: anthropic.BetaContextManagementConfigParam{
        Edits: []anthropic.BetaContextManagementConfigEditUnionParam{
            {OfCompact20260112: &anthropic.BetaCompact20260112EditParam{}},
        },
    },
    Messages: []anthropic.BetaMessageParam{ /* ... */ },
}

resp, err := client.Beta.Messages.New(ctx, params)
```

Append each response to the history with `resp.ToParam()`. Don't show or log the summary that a compaction block carries, since it can hold secrets.